PwC's legacy and mainframe modernization practice, led by partner Ussama Baggili, often receives projects at the last minute. A client may run AS400, a supply chain ERP (enterprise resource planning) system or a healthcare TPA (third-party administrator) system. These systems lack documentation or contain code that nobody can read because its authors have retired. Baggili told Anthropic that, if the client gives access to its code, PwC uses Claude Code to run the analysis and very quickly give a point of view in a deliverable-worthy package, leaving the client with documentation.